**Q: Can someone show a complete `.env` for running Anthropic's Email Agent Demo against Gmail? I don't know the host or port.**

The host is `imap.gmail.com` and the port is `993`. For Gmail, the Email Agent Demo (Anthropic's demonstration email client built on Claude and the Claude Code SDK) uses five variables:

```env
ANTHROPIC_API_KEY=your-anthropic-api-key
EMAIL_USER=your-email@gmail.com
EMAIL_PASSWORD=your-16-char-app-password  # NOT your regular password!
IMAP_HOST=imap.gmail.com
IMAP_PORT=993
```

Replace the first three placeholders with your Anthropic API key, your Gmail address and a Gmail App Password. The App Password is a 16-character password generated in your Google account after 2-Factor Authentication is enabled, and Gmail requires it instead of your regular password. These values are stored in plain text, so run the demo only locally on your personal machine.